A project coordinator copies a link to a Zoom whiteboard from her browser and wants to fetch that board through MCP. The link contains a string of mixed letters and digits and also a long number at the end, and she guesses that the number is the board's ID.

Her guess is wrong. For Zoom Whiteboard MCP, the `zoom-mcp/whiteboard` skill of the Zoom plugin in anthropics/knowledge-work-plugins says to use the URL segment after `/wb/db/`. A whiteboard link has this form:

```text
.../wb/db/<whiteboard_id>/p/<number>
```

The numeric segment after `/p/` is a page/subresource id and does not serve as the `whiteboard_id`. She takes the text between `/wb/db/` and `/p/` and passes it as `whiteboard_id` to the `get_a_whiteboard` tool.